**Q: I'm new to Zoom integrations. Can I just request one general "commerce" scope and use it for every Zoom Commerce API call?**

Don't plan on that. The Commerce reference in the partner-built Zoom plugin for Claude (anthropics/knowledge-work-plugins) notes that scope names in the Zoom Commerce API are defined per operation and frequently use granular scope names. Its advice is to check the Zoom API Hub operation page for the exact scopes before implementation. The reference's endpoint tables show only the method, path, summary and operation ID, so they will not tell you which scope a call such as `createQuote` or `getInvoiceDetail` needs. Look up each operation you intend to call on its API Hub page first.